# Questions and answers: valuation and conclusions in the sector-overview skill

*Where do valuation and investment views fall in the workflow?*

The `sector-overview` skill, found in the market-researcher agent plugin of Anthropic's anthropics/financial-services repository, has six steps. Defining scope, the market overview and the competitive landscape come first. Valuation context is fourth, investment implications fifth, and output sixth.

*What does valuation context include?*

Four things. It gives sector trading multiples (ratios of price or value to a financial measure), both at current levels and over their historical range. It identifies what drives a premium or discount, namely growth, margins and market position. It reports the multiples paid in recent M&A transactions. Finally, it asks, "How does the sector compare to the broader market?"

*What belongs under investment implications?*

This step locates the best risk/reward opportunities and the thematic bets that can be expressed through the sector. It also presents the sector's key debates, setting bull arguments against bear arguments, and the catalysts that could change the sector narrative.

*Does the conclusion change with the audience?*

It does when the report is for a client. In that case the skill instructs Claude to fit the "so what" to the client's own situation. A client might be identifying M&A targets, working on competitive positioning or weighing market entry, which are the three examples the skill names.

*Is the output investment advice?*

No. According to the repository's README, nothing in it constitutes investment, legal, tax or accounting advice, and its agents' outputs are staged for human sign-off.